# Runbook: Preparing a Shared Build Machine for Claude Platform on AWS

Follow these steps when provisioning a machine that builds Go, Java, Ruby and PHP projects which call Claude Platform on AWS (Anthropic-operated Claude API access through AWS).

**Step 1. Export the two required values.** These are the AWS region and the ID of your Claude workspace.

```bash
export AWS_REGION="..."
export ANTHROPIC_AWS_WORKSPACE_ID="..."
```

**Step 2. Verify with the `ant` CLI.** Anthropic's command-line tool has no client object to build. Once both variables are set, its commands go to Claude Platform on AWS, apart from `ant beta:worker`. The absence of an error proves little, because `ant` doesn't throw when the workspace ID is missing. Confirm the setup explicitly:

```bash
ant auth status
```

**Step 3. Fetch the Go, Ruby and PHP packages.**

```bash
go get github.com/anthropics/anthropic-sdk-go/v2
gem install anthropic aws-sdk-core
composer require anthropic-ai/sdk aws/aws-sdk-php
```

The Ruby and PHP lines each name two packages, the Anthropic SDK and an AWS SDK package. One module is enough for Go, as the client sits in its `aws` subpackage. Go projects import `anthropicaws "github.com/anthropics/anthropic-sdk-go/v2/aws"` and construct with `anthropicaws.NewClient(ctx, anthropicaws.ClientConfig{})`.

**Step 4. Inspect each Java build file.** It must list `com.anthropic:anthropic-java-aws` alongside `anthropic-java`, and the two versions must be identical. When someone upgrades one artifact, upgrade the other in the same change. Java code then attaches an AWS backend to the client builder:

```java
import com.anthropic.aws.backends.AwsBackend;

AnthropicOkHttpClient.builder().backend(AwsBackend.fromEnv()).build()
```